How was Claude Sonnet 5 evaluated for safety, and what was decided about deploying it? A developer looking into either question for this legacy model (Claude API ID `claude-sonnet-5`) needs the document in which Anthropic records both the evaluations and the decisions. That document is the model's system card, and the one for Claude Sonnet 5 can be read at https://www.anthropic.com/claude-sonnet-5-system-card.